A developer asks Claude Code for tests covering her last three commits, closes her laptop, and leaves for a conference. The session is still running later, but Claude has no view of the code it was supposed to test. The commits were never pushed, and she had started a cloud session from the terminal on a repository where the Claude GitHub App is installed. Such a session works from a fresh clone of the GitHub remote at the current branch, not from her local checkout. Checking `git status` and pushing beforehand prevents this outcome.